**Permissions, Connectors, and Models tabs in the role editor**

The Permissions, Connectors, and Models tabs are parts of the role editor for custom roles on the Claude Enterprise plan. Permissions configures admin permissions, which open administrative areas such as billing, identity, or privacy. Connectors governs the connectors the organization has added, such as Slack or Google Drive. Models configures model access. These three are separate from the Capabilities tab, where features like Chat and Claude Code are granted.